**Timeline of a first run of the knowledge-wiki quickstart**

This sequence follows the worked example of the knowledge-wiki quickstart (anthropics/claude-quickstarts) from installation to a finished wiki.

**Start.** The quickest entry is `claude "walk me through setting up the knowledge-wiki quickstart"`, run from `managed-agents/knowledge-wiki`. The manual route begins with `pip install -r requirements.txt`.

**Fetch.** The corpus concerns a real, completed take-private deal, and its public SEC filings come live from EDGAR because the repository does not include them. The SEC asks for a contact, so `EDGAR_USER_AGENT` is set to a name and email. Running `python3 fetch_data_room.py --tier=core` downloads 8 filings, 2.8 MB of text, the set used in the recorded run. Two small files marked as synthetic play the part of internal documents. One states an EBITDA estimate on a different basis from the company's reported number, which lets the user see the wiki hold the two apart.

**Open.** The command `jupyter lab distill_documents_into_knowledge_wiki.ipynb` opens the notebook.

**Build.** One message describes one dynamic workflow, which runs in one Managed Agents session. Its stages come in this order:

1. Extractors each receive a batch of documents and flag gaps.
2. A resolver works the top gaps.
3. Analyzers check what was filed against the documents, and an organizer tidies the whole wiki. These two roles make up the consolidation.

**Afterwards.** Run records are in a new folder under the system's temporary directory, which is `/tmp/knowledge_wiki-<uid>/runs/` on Linux, and only the user can read it. Most systems clear that location when the machine restarts, so `COOKBOOK_RECORDS_DIR` should be set when the records need a lasting home.